**Building a router around Claude Opus 5.6 and Claude Sonnet 5.6. Which switch directions preserve thinking?**

Moving onto them is broadly safe. Both read `thinking` blocks from Claude Opus 5.5, Claude Sonnet 5.5, Claude Haiku 5.5, Claude Opus 5 and earlier Opus, Sonnet and Haiku models. Claude Opus 5.6 additionally reads blocks from Claude Sonnet 5.6, Claude Fable 5.2 and Claude Mythos 5.2.

Leaving is different, since no other model reads their blocks. The single move away that keeps their reasoning is Claude Sonnet 5.6 to Claude Opus 5.6. Every other one, including Opus 5.6 to Sonnet 5.6, is a downgrade that loses the reasoning for that request. These rules have not yet been observed directly on the Claude API.